"Finishing with a session" has a specific meaning for self-hosted workers in Claude Managed Agents (beta). It happens in three cases: the session ends, you stop the session's work item, or the session sits idle for the worker's idle limit. The third case leaves the session open. Send it a new event, a user message for instance, and a worker claims it again, either the original one or a different one. That worker then downloads the attached memory stores afresh.